**My Ruby job worked this morning after `ant auth login`, and now every Claude request gets an authentication error. Nothing in the code changed. What happened?**

The access token has probably expired. Signing in with `ant auth login` stores an access token, and the Anthropic Ruby SDK does not renew it. Once it lapses, requests to the Claude API fail with an authentication error. Renew it from the shell:

```bash
ant auth print-credentials --access-token > /dev/null
```

The command renews the token and saves the replacement when the stored one has expired or has 2 minutes or less left. Keep the `> /dev/null` part: that redirect stops the token from appearing in your terminal and in logs.